**Parsing images and unknown values in an Inference hooks server**

An image in a conversation reaches your AI security server as an `attachment` block with no known file name and no text. A parser that requires strings in `file_name` and `text` will therefore not fit it. Inference hooks (a Claude Enterprise-only feature that requests allow or deny verdicts) use this convention broadly for unknown values. You can count on real values in each block's `type`, in `text` on text blocks, and in `content` and `is_error` on `tool_result` blocks. Apart from `tool_info`, which is dropped when it doesn't apply, any remaining field may hold `null`.